Before a round of one-to-one meetings, a sales manager wants a picture of her team: who reports to her, how attendance has looked, and where each person's goals stand. Her company keeps this information in Darwinbox. The Darwinbox MCP server, listed in the Claude marketplace, lets managers review team attendance, goals and reportees, meaning the people who report to them. She can ask Claude for these while preparing her notes. Each request runs as her, with her existing Darwinbox role permissions, so she sees what she could already see in Darwinbox. Which tools she gets depends on the modules and tool visibility configuration her organization has enabled for her.